Policy that a dev container's Dockerfile copies into place is only as firm as the repository's write permissions: whoever can write to the repo can alter or drop the lines. For Claude Code on Linux, those lines create the directory and copy in the managed settings file.

```dockerfile
RUN mkdir -p /etc/claude-code
COPY managed-settings.json /etc/claude-code/managed-settings.json
```

An organization that prefers its Claude Code policy to live outside the repository should use a different delivery path, server-managed settings.